**Q: Shutting down a native Zoom Video SDK app on Windows: my understanding is that I leave first, drop the listener next, and destroy last. Have I got the order right?**

That matches the order the Win32 sample uses, with a cleanup step between removing the listener and destroying. The production review in the UI Integration Guide for Zoom Video SDK Windows, from the partner-built Zoom plugin in Anthropic's knowledge-work-plugins repository, approved the cleanup sequence in ZoomVideoSDK.Win32, the native C++ sample that uses the SDK with no wrapper. The four steps run as leave, then removeListener, then cleanup, then destroy.